**Case study: two cofounders, two Claude Max plans, one Console organization**

Priya and Tomás each subscribe to Claude Max, and they build a scheduling agent together. Max, like Ultra and Team, includes monthly credits for the Claude API, meant for building and running your own applications and agents. The credits are delivered to a Claude Console organization that is linked to the plan, each billing cycle or monthly on annual plans. They aren't available on any cloud platform.

The cofounders hoped to send both sets of credits to the single organization where their agent runs. That arrangement isn't possible. A Console organization can receive credits from one plan only, and a plan can link to one organization only.

They settled on this:

- Priya links her plan to the shared organization, because that is where the agent is built.
- Tomás links his plan to a separate organization for his own experiments. He doesn't have one yet, so he can create it at platform.claude.com beforehand or during the claim flow.

Each has to make their own claim, since on Max and Ultra the subscriber is the person who claims. Priya also needs the Admin or Billing role in the shared organization. She opens **Settings > Billing** on claude.ai, finds the **API credits** section, and selects the organization. Linking it accepts the program terms.

Before selecting, she checks the organization name twice. Subscribers can't change the linked organization themselves, so a mistaken choice would mean contacting support to have it changed.